Sending Claude a few well-chosen pieces of a long document, rather than every page of it, is often enough to answer a specific question. To do this, an application first cuts the document into chunks, meaning smaller portions of the text, and then picks out the ones that match each question as it comes in. Each question can therefore bring a different set of chunks to Claude. This approach is named Retrieval Augmented Generation, usually shortened to RAG.